A business owner needs to see a fraudulent wire request, whereas a one-time password should be seen by the owner and no one else. That difference explains why two kinds of sensitive email get opposite treatment: a payment-detail change email is raised loudly, left undrafted and not suppressed, while the password is never reproduced. The contrast is drawn in the Gmail inbox traps guide of Anthropic's Small Business plugin, which notes that the wire-fraud case is handled separately in `inbox-manager`.